A vocabulary box at the top of a worksheet, or a teacher's permission for a student to hear the text read aloud, uses up none of a task's scaffold allowance in Anthropic's `k12-lesson-differentiation` skill. The same holds for sentence supports placed in the page header, conferring prompts and manipulatives. What does use the allowance is anything embedded and printed on every task: organizers, sentence supports and annotation cues. This sorting defines the scaffold density cap, the skill's ELA (English language arts) limit of 1–2 embedded scaffolds per task.